**Q: Porting my merchant UI from the commerce-agents Messages API runtime to the Agent SDK one. Where did the stream events and store context go?**

Both moved. In `merchant_agent_sdk`, the Agent SDK runtime, UI arrives after the turn finishes. Presentation payloads, including the preview card for a staged change, are returned in `result.ui` on the object `run_turn` gives back. Staged changes are read from `toolset.pending_host_approvals()` instead of from a stream event. This runtime also has no Merchant context block. Store context reaches the model in tool results, from `get_business_snapshot` and `recall_memories`, and one tool description has been adapted to say so.